The Admin API is the automated route for setting Claude Enterprise project tags, the beta labels that classify usage and cost by codes on claude.ai projects. It suits two situations. In one, the organization keeps its codes in another system and wants claude.ai to match that system. In the other, there are too many projects to tag by hand in claude.ai. Either way, the organization's own systems set each project's values.